# Questions about combining code execution with your own tools

A Claude API request can list the code execution tool, which runs Bash commands and file operations in a sandbox, together with client tools, which the application defines and runs. The answers below hold in any SDK language for supported models such as `claude-opus-5-6`, except where a model is singled out.

**Who runs what?**
The API runs all code execution commands server-side. The application runs only its client tools and returns `tool_result` blocks only for those.

**When does a code execution result show up?**
Ordinarily it reaches Claude inside the same request, and the response shows it interleaved with the `server_tool_use` blocks that record the commands. The exception is a turn in which Claude calls a client tool alongside code execution. That response contains the code execution call but not its outcome. The outcome is delivered in a subsequent response, once the application has sent back the results of its client tools.

**Do separate requests share a container?**
Only when asked to. Each request is given a new container unless it passes back the container ID from an earlier response, found as `id` on the top-level `container` object.

**Do Python variables survive from one request to the next?**
They do with `code_execution_20260120` or later plus programmatic tool calling, the feature that lets code in the sandbox call the request's other tools. Under those conditions the interpreter's state, variable bindings included, carries over between requests that reuse one container. Claude Haiku 4.5 lacks both programmatic tool calling and this persistence, so on that model `code_execution_20260120` and `code_execution_20260521` behave like `code_execution_20250825`.